**What is Propper, the plugin in the Claude marketplace?**

Propper is a plugin listed in the Claude marketplace for creating, sending and tracking agreements for e-signature. Its listing names four jobs: generating documents from templates, placing signature fields, routing documents for signing, and monitoring their status. Taken in order, those jobs cover an agreement from the first draft through to checking on its status after it has gone out. The plugin includes a Propper connector and a set of skills for agreement work, among them a starter library of templates and a skill for comparing two versions of a contract.